The description of the matter-workspace skill, part of the ai-governance-legal plugin in Anthropic's claude-for-legal repository, names three occasions for its use. The first is work across multiple clients or matters. The second is a user saying "new matter", "switch matter", "list matters" or "close matter". The third is when any substantive skill needs to know which matter it is working in.